**My workspace's page doesn't show Safety Case and Transcript storage. A coworker says it's optional anyway, so can I just save?**

No. If the Claude Console doesn't show that setting, contact your Anthropic account team before you save.

Your coworker probably saw the Console mark the setting as optional, which it can do. Enterprise Frontier Safeguards (EFS, in beta) on Claude Platform on AWS requires a bucket there regardless of the label, since it sets where Anthropic sends Transcripts and Safety Cases for your team to read. With the setting empty, the save might fail, or it might leave Anthropic Human Review on. Human Review is the review of prompts and responses by a small, specialized Anthropic team, and under EFS it's always off.